**Drawing the arrows for a second attempt**

A developer of a locksmith training app is sketching what happens when a model's safety classifiers decline a trainee's question. A different model should get a try. The open question on the whiteboard is which box sends that second attempt.

Claude Platform gives two answers.

With client-side fallback, the retry comes from the application's side. A middleware in the Anthropic SDKs, meaning a hook that runs around each request, retries the refused request on the fallback models that the developer lists.

With server-side fallback, the Claude API does the retry. It sends the refused request to a fallback model within the same call and returns one response.

If the app already uses an Anthropic SDK and wants its listed models tried from there, client-side fallback fits. If the app should make one call and read one response, server-side fallback fits.